The next 3-5 years is the horizon for the projected market growth rate when Claude researches a company's industry. Alongside that projection, Claude gathers the market's historical growth rate, the main trends speeding up or slowing down growth, and the technology changes with an impact on the industry. This list is the growth-drivers part of Step 5 (Industry Analysis) in Task 1 (Company Research) of the initiating-coverage skill, which Anthropic publishes in its financial-services GitHub repository.